# Field guide to certificate files on a Docker Compose tunnel host

Replacing the certificate authority (CA) of a Claude Enterprise MCP tunnel on Docker Compose touches a handful of paths in the deployment directory.

**`data/ca.crt` and `data/tls.crt`.** When you supplied no certificate, the setup component writes its CA and the proxy's server certificate to `data/`. Having rerun setup, prove that one signed the other, and go on only after `OK`. Any other output means revoking nothing.

```bash
sudo openssl verify -no-CApath -no-CAstore -CAfile data/ca.crt data/tls.crt
```

**`data/own-ca/`.** This holds a CA and key that you supplied. The following command, run on the first host if you added hosts, writes the new files over the old ones and then runs setup:

```bash
sudo install -m 0400 -o 65532 -g 65532 /path/to/ca.crt /path/to/ca.key data/own-ca/ &&
  docker compose run --rm -T setup
```

Ahead of the first run, and only then, read the old certificate with `sudo cat data/own-ca/ca.crt` and store it beside the old `ca.key` in your secrets manager. Retain the pair until the old CA is revoked.

**The saved pair.** It lets you reverse the change as long as the old CA is active and over 90 days from expiry. Redo the issue and check steps with the old files, recopying to every added host. Complete this before the new CA is revoked, leave the old CA alone, and end by revoking the unused certificate.

**The `mcp-proxy` log.** In either procedure, repeat `docker compose logs --since 1h mcp-proxy` until `TLS certificate reloaded` appears with a timestamp later than the setup run. Should 2 minutes pass without it, create the proxy and tunnel client containers again instead. Added hosts each need a copy of the new certificate.